Mintlify's AI-powered documentation assistant, built on Claude Opus 4.5, was included on every Mintlify documentation site at the time of Anthropic's case study. It answered natural language questions using documentation, code examples and live API schemas. It fetched those schemas through tool use, so that responses reflected the current state of each customer's product. For complex, multi-step queries, the assistant broke the question down, pulled from multiple documentation sections and delivered step-by-step answers.